**Q: A colleague told me the LSEG bond basis command also checks the credit curve of the government behind the bonds. Is she right, and how does it pick the country?**

A: She is right. The sixth step of `/analyze-bond-basis`, a command in the partner-built LSEG Financial Analytics Plugin, adds sovereign credit context. It tells Claude to call `credit_curve` for the sovereign relevant to the future being analyzed. The command gives two examples: "DE" for the Bund and "US" for a Treasury future. An analysis of FGBLc1 (Euro Bund) would therefore use "DE", and one of TYc1 (US 10Y Note) would use "US". This step follows the historical basis step and comes just before the report is synthesized.